**Q: Someone in our Zoom session dropped off Wi-Fi three times and came back each time. What should my usage counter do about people like that?**

The Zoom plugin's Minutes Calculation for Billing guide covers this case with two of its accurate-tracking practices. The first is to handle reconnections, because participants may disconnect and rejoin. The second is to deduplicate participants, because the same user may rejoin multiple times.

Applied to your example, the tracking code should expect that person to leave and come back during the session, and it should recognize the repeated joins as one user rather than several different people. This matters for the Video SDK in particular, which the guide says is billed in participant-minutes, the sum of each participant's session duration.